**Q: I'm new to community management and was reading about Sourcegraph's use of Claude. What problem were they trying to fix in the first place?**

The problem was a gap between users and the people building the product. Justin Dorfman, Open Source Community Manager at Sourcegraph, put it this way in Anthropic's case study: "there was a disconnect between the community and our product team. To reduce churn and increase retention, we need to listen to our customers." He tied that listening to the company's business as well, saying of those customers, "They're crucial for gauging developers' use of AI, which informs our enterprise offerings." Sourcegraph, a code intelligence company, adopted Claude for Work to turn community feedback into insights that the product team could act on.